**Which network settings can stay as they are in Anthropic Python SDK v1**

Omar, a junior developer at a translation agency, was told to replace everything with "httpx" in its name while upgrading the Anthropic Python SDK from `0.x` to v1. His search stops on this code:

```python
from anthropic import Anthropic, DefaultHttpxClient

client = Anthropic(
    http_client=DefaultHttpxClient(proxy="http://my.proxy.example"),
)
```

He should leave it alone. Version 1 moved its HTTP layer to `httpx2`, and the names that the SDK itself re-exports already point there. `anthropic.Timeout`, `anthropic.DefaultHttpxClient`, `anthropic.DefaultAsyncHttpxClient` and `anthropic.DefaultAioHttpClient` all keep working unchanged.

The edits belong where his code builds objects directly from the old `httpx` package and passes them to the client, for example an `httpx.HTTPTransport` or an `httpx.Timeout`. Those must now come from `httpx2`, most simply through `import httpx2 as httpx`.